The project-artifact skill, in the anthropics/claude-plugins-official repository, treats any value derived from a branch name or pull request title as untrusted markup. Two escaping rules follow for the HTML status page that it generates. Inside the `artifact-state` JSON, the state block used for refreshes, `<` is written as `\u003c`. In the cells that readers see, the same values are entity-encoded.